**I'd rather click than code. Where in the Claude Console do I restrict my Managed Agent's websites, and where are the search location and fetch size settings?**

They are in two places. For Claude Managed Agents (beta header `managed-agents-2026-04-01` on the API), open the agent form in the Claude Console and find the **Built-in tools** card. Its `web_search` and `web_fetch` rows are where you set the allowed or blocked domains for each tool.

The other two settings go in the **Raw** view of the agent's configuration. There you set `user_location`, which localizes `web_search` results, and `max_content_tokens`, a positive integer that caps how much page content `web_fetch` adds to the context.